Because a rubric for subjective work depends on the project, anthropics/cwc-long-running-agents leaves it out, even though its README counts it as a fourth core piece beside the default-FAIL contract, the fresh-context evaluator and the agent-maintained handoff. Users who need one add it to the evaluator subagent themselves. The suggested approach replaces binary pass/fail with scoring principles covering functionality, design, craft and originality, illustrated by few-shot examples. This pattern is listed as "Grading rubrics," with the `frontend-design` plugin named as a reference.